Grafana built an intelligent assistant powered by Claude that lets users extract insights from observability data through natural language. Anthropic cites it in the article "What are the key benefits of transitioning to agentic coding for software development?" as a demonstration of democratized access to complex capabilities. According to Anthropic, this kind of analysis could previously be performed only by someone with specialized query language expertise.